**`mcp_servers` and `mcp_toolset` work as a pair**

`mcp_servers` declares an MCP server for an agent in Claude Managed Agents (beta), using three keys: `"type": "url"`, a `name` and a `url`. An `mcp_toolset` entry in `tools` then points at that server by repeating its name in `mcp_server_name`. In the Python SDK:

```python
research_agent = client.beta.agents.create(
    name="researcher",
    model="claude-haiku-5-5",
    mcp_servers=[
        {"type": "url", "name": "github", "url": "https://api.githubcopilot.com/mcp/"},
    ],
    tools=[{"type": "mcp_toolset", "mcp_server_name": "github"}],
)
```

The string `"github"` links the two entries. Authenticating to the server takes a vault credential, which is passed when the session is created.